# Decision guide: when an openshell-policy workaround can be removed

The openshell-policy reference implementation in anthropics/claude-quickstarts carries several workarounds for behavior it saw in NVIDIA OpenShell 0.1.2 under the docker driver. Its `ISSUES.md` reports each problem for OpenShell's maintainers to confirm and fix, setting out the run, the result, the expectation and the interim measure, and it says a workaround can go when its issue is fixed upstream. Four workarounds follow, each with the upstream change the project expects.

**`agentpolicy collect-audit` reading the gateway's log stream.** Keep it while no OCSF JSON audit file is written. The command gathers evidence from the stream because 0.1.2 produced no such file under the docker driver.

**Injection defence in `src/agentpolicy/shorthand.py`.** Keep it while OCSF events arrive as shorthand text. In that text the binary path, host and request path are chosen by the sandboxed program and sit beside the supervisor's verdict, so a consumer building evidence has to guard against injected text. The need disappears if events arrive as structured data, ideally their full OCSF JSON.

**The guide in `sandbox/openshell-skills/`.** Keep it while OpenShell's policy advisor guide does not reach the workload. Without the guide, agents instructed to read it located `policy.local` but would not guess at its API, and no policy proposals were filed. The sandbox image therefore copies in the 0.1.2 guide.

**Port handling in `src/agentpolicy/convert.py`.** Keep it while the gateway's policies carry both `port` and `ports` and `openshell-prover` rejects that combination. The converter writes a single form and refuses a rule if the two values disagree. Either of two upstream changes would meet the project's expectation: the gateway emitting one form, or the prover accepting `port` when it equals the only element of `ports`.